**Q: I just added the Honeycomb plugin and see a `/honeycomb-setup` command. I figured it adds OpenTelemetry instrumentation to my app. Is that what it does?**

No, its job is different. The Honeycomb plugin's command sets up the Honeycomb MCP server connection for Claude Code:

```
/honeycomb-setup
```

The plugin, listed in the Claude plugin marketplace, is designed to complement the Honeycomb MCP server, and this command is the piece that sets up the link between Claude Code and that server. Instrumenting your application falls to the plugin's skills. The `otel-instrumentation` skill covers OpenTelemetry SDK setup, custom instrumentation and sending data to Honeycomb, while `otel-genai-instrumentation` covers GenAI/LLM applications.